Priya runs infrastructure for a small translation startup. She keeps everything in Terraform and wants her configuration to read how much traffic one team's Anthropic workspace is allowed.

The Anthropic Terraform provider, published as `anthropics/anthropic` and in public beta, has a data source for this: `anthropic_workspace_rate_limits`. It lists the rate-limit entries of a single workspace. The only required argument is `workspace_id`, a String holding the ID of the workspace. The results come back in `items`, a read-only list.

```hcl
variable "workspace_id" {
  type = string
}

data "anthropic_workspace_rate_limits" "team" {
  workspace_id = var.workspace_id
}

output "rate_limits" {
  value = data.anthropic_workspace_rate_limits.team.items
}
```

Because the provider is beta pre-release software, Anthropic warns that later development may bring breaking changes that require updates to her configuration.